The `ant` CLI's `beta:sessions connect` command, which requires version 1.32.0 or later, attaches your terminal to a Claude Managed Agents session that already exists. Its argument is the session's ID, and that session must be in your workspace:

```bash
ant beta:sessions connect sesn_011CZkZAtmR3yMPDzynEDxu7
```

Replace the sample ID with your own. It appears in the response returned when the session was created, in the output of `ant beta:sessions list`, and in the Claude Console.